A backend developer has just finished a feature and needs a guide written for it. He would like to hand the job off from his Claude conversation and check on it afterwards, so he looks for tools that deal with submitted work.

Promptless, a documentation plugin on the Claude marketplace, includes six tools with "task" in their names:

- `submit_documentation_task`
- `get_task_status`
- `list_recent_tasks`
- `wait_for_task_update`
- `send_task_message`
- `answer_task_question`

Read by name, the set covers submitting a documentation task, getting its status, listing recent tasks, waiting for an update, sending a message, and answering a question. His goal also matches a use that the Promptless listing names, which is drafting new content alongside the code it documents. The listing shows only the names of these tools.